Refactoring responsive layouts in a large codebase involves reading the existing stylesheets, finding problems tied to particular viewport sizes and changing the files to fix them. Anthropic's October 10, 2025 article "Build responsive web layouts" assigns this work to a command-line tool that makes the fixes directly in the developer's files and that, as of the article, needed npm installation and API access. The tool is Claude Code.